"Enable thinking," as worded in Claude API errors about turning thinking off, refers to adaptive thinking. A request gets adaptive thinking in either of two ways: it omits the `thinking` parameter, or it sets the type explicitly as shown below. For example, the 400 error for `xhigh` or `max` effort with thinking off on Claude Opus 5 ends by offering "or enable thinking" as a fix.

```json
"thinking": {"type": "adaptive"}
```